RAG stands for retrieval augmented generation, and it can be particularly useful in three cases: tasks needing up-to-date information, tasks needing domain-specific knowledge, and tasks needing explicit citation of sources. By passing retrieved material to a language model such as Claude, RAG grounds the response in evidence beyond the training data, reduces reliance on memorization and improves factual accuracy. One caveat applies: results depend on the quality and relevance of the external knowledge base and of the knowledge retrieved at runtime.